A logistics startup evaluates Claude Fable 5 by asking it to rename variables and write short helper functions. The results are fine, but the team sees little reason to switch models. Meanwhile, its route-planning rewrite, a loosely defined job that would take an engineer weeks, sits untouched.

The rewrite is the better test. Claude Fable 5 takes on problems that were too complex, long-running, or ambiguous for prior models, and it is particularly effective at end-to-end work that takes a person hours, days, or weeks. Teams seeing the best outcomes apply it to their hardest unsolved problems, while testing only on simpler workloads tends to undersell its capability range. The startup should put the route-planning rewrite into its evaluation. The small jobs can stay as well, since Claude Fable 5 also performs reliably on more straightforward tasks.